A change of household partway through a thread ends Claude's questioning of CAISey, the assistant of CAIS. Should an answer after the first name a household different from the thread's own, Claude sends no further question and reports `IDENTITY MISMATCH`. Any household a later answer names has to be the one the thread began with, a requirement found in `ask-caisey.md` within the Claude for Financial Advisors plugin from Anthropic.